An economics teacher, Mr. Okafor, is preparing a lesson on how prices form in a market, and he would like real cryptocurrency figures to show his students. He has a Coinbase account and wants to know how much market information he could look up from inside Claude.

The Coinbase connector for Claude lets users look up products and market prices, and six of its tools serve that purpose. All six names begin with `coinbase_products_`:

- `coinbase_products_list`
- `coinbase_products_get`
- `coinbase_products_ticker`
- `coinbase_products_candles`
- `coinbase_products_book`
- `coinbase_products_best_bid_ask`

These product and market data tools sit beside the connector's account tools for balances, portfolios, orders and fees. Mr. Okafor gets them by selecting "Add to Claude" on the Coinbase listing in the Claude marketplace on claude.com. His access through the connector is read-only, so previewing or placing a trade would still take the Coinbase app.